**Why a group's total is null**

Web search alone cannot list a registry search completely, so a trial list gathered that way carries a note stating that it is incomplete. The `"total"` field, which holds the registry's total in runs with an outside registry route, is set to `null`, and the origin is given as `"source": "web search"`. These markings identify a group search from a run that was allowed web search but had neither a registry connector nor web fetch, in Anthropic's Clinical Trial Forecast skill (anthropics/life-sciences repository).